In Python, a Claude Managed Agents `system.message` event is a dictionary with a `type` and a `content` list, passed to the beta `events.send` method. Each entry in `content` is a text item, and the list accepts 1 to 1000 of them. The event appends system context mid-session and works only when the agent's primary model supports it.

```python
client.beta.sessions.events.send(
    session.id,
    events=[
        {
            "type": "system.message",
            "content": [
                {"type": "text", "text": "The user's current timezone is America/New_York."},
            ],
        },
    ],
)
```